**Q: I just installed Claude Code. Is there some special command syntax I have to learn before I can ask it to do anything?**

No special syntax is needed for prompts. You talk to Claude Code in natural language, the same way you would talk to any AI assistant. What helps most is being as descriptive as possible. Instead of typing "add dark mode," say where the control goes and what constraints apply:

```
My app needs a dark mode implemented across the entire app. Can you create a toggle switch on the header that allows a user to toggle between light mode and dark mode? I need you to find a good contrast color that works based on my existing light theme.
```

That prompt gives Claude Code the scope (the entire app), the location (the header) and a design requirement (contrast with the existing light theme).